The `anthropic` crate, Anthropic's Rust SDK for the Claude API, follows SemVer (semantic versioning) as Cargo defines it. One exception applies: items in `beta` modules may change in a minor release. The SDK as a whole is also a public beta and pre-release software, so there may be breaking changes that require updates to your code as development continues.